To join a Zoom Video SDK session, a token carries the SDK key, the session's name, the user's role, and when the token was issued and expires. The Session Join Pattern guide in the partner-built Zoom plugin maps these to JWT claims: the session name goes in `tpc`, the SDK key in `app_key`, the role in `role_type`, and the two times in `iat` and `exp`. Signing uses the SDK secret. The Node.js version looks like this:

```javascript
const payload = {
    app_key: sdkKey,
    iat: iat,
    exp: exp,
    tpc: sessionName,
    role_type: roleType // 0=participant, 1=host
};

return jwt.sign(payload, sdkSecret);
```